Sending messages to Claude and managing an Anthropic organization call for attention to which credential is in use. The Messages API cannot be called with an Admin API key, or with a token that carries the `org:admin` scope alone. Admin API endpoints, in turn, are closed to API keys scoped to a workspace. Such a key can make just one Admin API call, `GET /v1/organizations/me`.